**Custom hooks as preprocessors in Claude Code**

Custom hooks in Claude Code can preprocess data before Claude sees it, which keeps context small and lowers token use. Take a 10,000-line log file that needs to be checked for errors. Instead of Claude reading the whole file, a hook can grep for `ERROR` and return only the matching lines. That reduces the context from tens of thousands of tokens to hundreds.